**Q: I'm new to this API. Our weekly Claude Code Security scan seems to have a different schedule now. Can I see when it was changed or removed?**

Yes. The Compliance API's `GET /v1/compliance/activities` endpoint lists activities for your organization, and two activity types cover recurring scan schedules on Claude Code Security projects. When a schedule is set, or an existing one is replaced, the feed shows `claude_code_security_scan_schedule_updated`, so a newly set schedule also arrives as "updated". When a recurring schedule is deleted from a project, the feed shows `claude_code_security_scan_schedule_deleted`. Put both names in the `activity_types[]` query parameter. A pause of scheduled scanning is a different event, recorded as `claude_code_security_scan_project_updated`.